Flashcards in a study app for AI terminology pair every Claude Mythos model with a Claude Fable model, because the author noticed that Anthropic writes them up together. One card is stuck: she cannot find a Fable partner for Claude Mythos Preview, and she has left its reference field empty.

No partner is needed. Claude Mythos Preview is documented alone, in the Claude Mythos Preview System Card at https://www.anthropic.com/claude-mythos-preview-system-card. A system card is Anthropic's detailed documentation of one or more Claude models. The pairing she noticed holds for the numbered versions: Claude Mythos 5, Claude Mythos 5.1 and Claude Mythos 5.2 each share a card with the Claude Fable model of the same version. The Preview flashcard should carry its single-model link and no Fable name.